`sudo ls -l data/connect-token` confirms that a Docker Compose install of a Claude Enterprise MCP tunnel has stored its new connect token during a domain or ID correction. It ends this command, run from the deployment directory, which writes the file with mode `0400` and owner and group `65532`:

```bash
(
  sudo -v && printf 'Connect token: ' && read -rs TOKEN; echo
  [ -n "$TOKEN" ] && printf %s "$TOKEN" |
    sudo install -m 0400 -o 65532 -g 65532 /dev/stdin data/connect-token &&
    sudo ls -l data/connect-token
)
```

Look for the current time and a size above zero. Research preview tunnels need release 3.0.0 or later.